The legacy Workbench (platform.claude.com/workbench), a tool in the Claude Console, received an end date in a July 17, 2026 notice: access would stop on August 17, 2026. The updated Workbench at platform.claude.com/playground did not support the legacy tool's saved prompts, variables, or evals. Users who wanted to keep any data could export it from the banner and under **Organizational Settings**.